**Replacing dated backup folders**

Before every Claude session on her weather-station firmware, a hobbyist copies the whole project into a folder named after the date. It lets her undo a bad session, but the copies don't say what changed or why, and Claude has no history to consult when it resumes.

Git fits this need. As a state-tracking tool for Claude's long-running work, it supplies two things: a log of what has been done, and checkpoints that can be restored. Claude's latest models perform especially well at using git to track state across multiple sessions.

She turns the project into a repository and changes her prompt:

```text
Review the git logs before you start. Commit your work as you complete each piece.
```

A new session can now read the log to learn where things stand, and a broken sensor driver can be rolled back to an earlier checkpoint.